**Q: I skipped Claude Code 2.1.116. Any small everyday improvements in it that I'd actually notice?**

Three are easy to run into. First, `/doctor` became available while Claude is responding, so you can open it without waiting for the current turn to finish. Second, search in `/config` started matching option values, which means that searching "vim" finds the Editor mode setting. Third, the Bash tool began surfacing a hint when `gh` commands hit GitHub's API rate limit. Anthropic's stated purpose for that hint is to let agents back off instead of retrying. All three shipped together in Claude Code 2.1.116.